**An approval request after updating on Foundry**

Sam, a contractor, entered his client's configuration address into Claude Desktop's Settings himself. After an update, the app asked him to approve an Azure AI Foundry resource name. He declined, and the app quit.

Claude Desktop v2.2553.0 (2026-09-17) changed `inferenceFoundryResource` in third-party (3P) deployments. When the value is delivered by a bootstrap URL (an address that supplies configuration) that the user configured in Settings or a local configuration file, the user must approve it before it takes effect. Declining quits the app. The Foundry base URL and other providers' endpoints already worked this way. Because the resource name is required, each such Foundry install prompts once after updating, so Sam needs to approve it.

Values delivered through device management, or by a bootstrap URL that device management set or that `trustBootstrapDelivery: true` covers, never prompt.